`results.push` is where a manual TypeScript loop over Claude's beta browser toolset records the answer to a call it skips after an earlier failure in the turn. `results` is the turn's array of tool results, and `call` is the skipped `tool_use` block:

```typescript
const NOT_EXECUTED = "Not executed: an earlier action in this turn failed.";

results.push({
  type: "tool_result",
  tool_use_id: call.id,
  toolset_name: call.toolset_name,
  content: NOT_EXECUTED,
  is_error: true
});
```

The object is built directly, so the driver's `toolResult` method isn't invoked for this call and the browser does nothing.